**Signing up for Claude for the first time**

Walter runs a bakery and has watched his daughter draft supplier emails with Claude on her laptop. He keeps borrowing her login and would like one of his own, but he doesn't know where to begin.

Creating a Claude account takes three steps:

1. Go to claude.ai.
2. Select **Continue with Google**, or enter an email address.
3. Follow the prompts to complete registration.

The same address, claude.ai, is where Walter starts a new chat and where he gets back to his earlier chats. He can compare Claude plans and pricing at claude.com/pricing. One group skips this process: people who use Claude for Government have their access set up by their agency's administrators, so they don't need to create an account.